"Never delete a section" is one of the guardrails in the `/privacy-legal:customize` skill, which edits the privacy practice profile in Anthropic's claude-for-legal repository. If a user wants to "remove" a regulatory regime from scope, the skill tells Claude to offer to mark it `[Not currently in scope]` instead of deleting it. Claude is also to explain what flagging drops as a result of that marking.